**Will a second `tool_result` always close my async call?**

*I'd like to tell Claude that my build has passed the halfway point, but I'm afraid it gets treated as the answer.*

It stays open if you mark it as running. Async tools on the Claude Messages API call this a progress update: a late result (any result after the call's first one) that is also a running result. Reuse the call's ID and set the status:

```json
{ "type": "tool_result", "tool_use_id": "toolu_01", "content": "Job 12 is halfway done.", "status": "running" }
```

If you leave out `status: "running"`, the block becomes a final result and ends the call. Send the real outcome that way once the build completes. This applies to custom tools that the request defines, on Claude Opus 4.8 and newer models.